**Added a route, do I need to reissue the certificate?**

*Our self-issued server cert for an MCP tunnel names only `wiki.<tunnel-domain>`. Today I added a `tickets` route.*

With that certificate, yes. The server certificate that the MCP tunnel proxy presents must have a Subject Alternative Name (SAN) containing a DNS name that matches `<route>.<tunnel-domain>`, where the tunnel domain is the base domain assigned to your tunnel. Nothing in yours matches `tickets.<tunnel-domain>`.

Either issue a certificate that includes the new name, or use the wildcard `*.<tunnel-domain>`, which covers all routes, including ones you add later. The setup component's automatically generated server certificate uses a wildcard SAN. MCP tunnels on Claude Platform are in research preview.